**"Prefix" as a term for thinking blocks**

In the Claude API, "prefix" names everything that stood ahead of a thinking block when Claude produced it. Three parts make it up: the `system` prompt, the `tools` definitions, and every earlier message in the conversation. The reasoning inside the block is about exactly that content. On models with preserved thinking, Claude Haiku 5.5 among them, the prefix check uses the prefix as its object of comparison when the block is sent back in a later request.